A retail analytics dashboard lets store managers ask for a trend chart of weekly sales. The developer's workaround pastes spreadsheet rows into the prompt, asks Claude for numbers, and draws the chart with separate code. He would prefer to hand over the dataset and get a finished chart back.

The Claude Files API is particularly useful alongside the code execution tool for this round trip. It supplies inputs such as datasets and documents, and it delivers outputs such as charts.

First, the app uploads the sales dataset and receives a `file_id`, the unique identifier of the stored file. Next, a Messages API request refers to that ID in a `container_upload` content block, which sends the file to the code execution tool. When the tool creates the chart, the app downloads it through the Files API, since files created by code execution are downloadable.